A developer prototyping a garden-planning assistant on Claude Opus 5.6 keeps hunting for a switch that makes Claude reconsider its plan after a soil or weather lookup. She is also undecided between the Messages API and Managed Agents.

Reasoning between tool calls is called interleaved thinking, and it comes with adaptive thinking, where Claude determines when a result needs more thought. In the Messages API it is on by default as part of adaptive thinking. To read the reasoning in each response of the loop, she can pass this argument to `client.messages.create` in the Python SDK:

```python
thinking={"type": "adaptive", "display": "summarized"},
```

Managed Agents sets adaptive thinking itself, so interleaved thinking is always on there. Neither product asks her for a separate interleaving switch on Claude Opus 5.6.